**Q: Zoom Video SDK for Linux: which callbacks cover joining, leaving, errors and passwords?**

Five methods of `IZoomVideoSDKDelegate`, the SDK's C++ event callback interface, make up the session group, according to the Linux API reference in the partner-built Zoom plugin. `onSessionJoin()` and `onSessionLeave()` take no arguments. `onError` carries two values, a `ZoomVideoSDKErrors errorCode` and an `int detailErrorCode`. The two password callbacks, `onSessionNeedPassword` and `onSessionPasswordWrong`, each receive an `IZoomVideoSDKPasswordHandler* handler`.

```cpp
virtual void onSessionJoin() = 0;
virtual void onSessionLeave() = 0;
virtual void onError(ZoomVideoSDKErrors errorCode, int detailErrorCode) = 0;
virtual void onSessionNeedPassword(IZoomVideoSDKPasswordHandler* handler) = 0;
virtual void onSessionPasswordWrong(IZoomVideoSDKPasswordHandler* handler) = 0;
```